**Q: Am I right that in Anthropic's dpa-review skill, a team's negotiating numbers and the legal minimums come from two different places?**

That's right. In the term-by-term review of a Data Processing Agreement (DPA), the dpa-review skill of the privacy-legal plugin draws specific numeric and substantive positions, such as notice periods, breach timelines and acceptable/unacceptable floors, from the `## DPA playbook` section of this file:

```
~/.claude/plugins/config/claude-for-legal/privacy-legal/CLAUDE.md
```

Regulatory floors, the minimums that any DPA has to clear, come from primary law instead. For those, the skill tells Claude to research the currently operative rule for each applicable regime and to cite primary sources before stating a floor.